**Choosing the computer use tool by platform**

The platform determines whether existing computer use code needs a new tool declaration for Claude Fable 5.2 or Claude Mythos 5.2. On Amazon Bedrock, both models accept `computer_20251124`; with the InvokeModel API, send `computer-use-2025-11-24` in the request body's `anthropic_beta` array. Everywhere else, including the Claude API, that tool type is rejected with a 400 error. On those platforms the agent loop has to be updated, and the `tools` array should declare `computer_toolset_20260801`.